**The NetSuite listing in the Claude marketplace**

Among the listings in the Claude marketplace is one titled NetSuite, found at claude.com/marketplace/plugins/oracle-netsuite. Its tagline reads "Connect Claude to NetSuite data for analysis & insights", and it describes itself as "A flexible and scalable way to connect Claude to NetSuite and use AI to query and analyze NetSuite data."

Under a heading called Tools, the listing names 17 items. Every one of those names begins with the same prefix, `ns_`. Eight of the 17 concern records, reports and saved searches.

Records account for four of them. Three names join a verb to the word Record: `ns_createRecord`, `ns_getRecord` and `ns_updateRecord`. The fourth, `ns_getRecordTypeMetadata`, names record type metadata rather than a record.

Reports and saved searches follow a shared pattern, in which each subject has one tool whose name contains "list" and one whose name contains "run". For reports the pair is `ns_listAllReports` and `ns_runReport`. For saved searches the pair is `ns_listSavedSearches` and `ns_runSavedSearch`. The two "list" names use a plural noun (Reports, SavedSearches), while the two "run" names use a singular one (Report, SavedSearch). The word "All" appears only in the report tool, so the two "list" names are not exact parallels.

Four record tools, two report tools and two saved search tools make eight, which leaves nine further `ns_` tools on the NetSuite listing.